Waiting at an airport gate, a field sales rep tries from her phone to move her older Claude workspaces to the version that runs threads in parallel. One of them is shared with her whole region.

She is trying to upgrade classic projects to the new version of Claude projects, in public beta on Team and Enterprise plans. Most projects can be upgraded by the user who created them, with exceptions:

- Shared projects and some projects with scheduled tasks or local folders can't be upgraded.
- Organizations with custom data retention can't upgrade at launch.
- Upgrades can't be started in Claude Mobile.

Her phone app can't start the upgrade, and the regional project can't be upgraded because it is shared. Projects that can't be upgraded stay on the classic version, and Claude tells the user why.